**What should a platform tell Example Co before linking its workspace?**

Three points are worth passing on. First, once Example Co's Amazon S3 or Google Cloud Storage bucket is successfully attached for the first time, it is tied to the platform's organization. Second, the new workspace gets Access Transparency, and there's no turning it off later. Third, a rule against protected health information applies. All three come with creating a customer-linked workspace on Claude Platform under Enterprise Frontier Safeguards (EFS), which is in beta.